**Claude Code keeps kicking off our entire test suite after touching one service, and it times out. How do I fix that?**

Scope your test and lint commands per subdirectory. Anthropic's article "How Claude Code works in large codebases" recommends that each subdirectory-level CLAUDE.md file, the context file Claude reads for that area, specify the commands that apply to that part of the code. Running the full suite after a change to a single service causes timeouts and spends context on irrelevant output. The approach works well for service-oriented codebases, where every directory has its own test and build commands. Anthropic notes that it is harder to achieve in compiled-language monorepos with deep cross-directory dependencies, and there it may require project-specific build configurations.